**Q: My understanding is that CodeRabbit is a fairly young code review company that builds on Claude. Is that right, and how big is it?**

That's right. CodeRabbit is an AI code review platform founded in 2023 by Harjot Gill, its CEO. Its stack is the Claude Platform and Claude Code. On scale, Anthropic's May 27, 2026 article "How CodeRabbit used Claude to build an agent orchestration system" reported that CodeRabbit reviewed 2 million pull requests per week across more than 15,000 customers. Those figures describe the company as of that article's date.